# Archive, delete and redact compared in the beta Bedrock API

The beta Bedrock API has separate archive, delete and redact operations, and its reference does not list the same ones for every object. Archive and redact are `POST` requests to a suffix on the object's path. Delete uses the `DELETE` method on the path itself.

| Object | Archive | Delete | Redact |
|---|---|---|---|
| Agent | Listed | Not listed | Not listed |
| Session | Listed | Listed | Not listed |
| Session thread | Listed | Not listed | Not listed |
| Memory store | Listed | Listed | Not listed |
| Memory version | Not listed | Not listed | Listed |

**Agents** are archived with `POST /anthropic/v1/agents/{agent_id}/archive`. Their versions can be listed with `GET /anthropic/v1/agents/{agent_id}/versions`.

**Sessions** offer both archive and delete. `POST /anthropic/v1/sessions/{session_id}/archive` archives one, while `/anthropic/v1/sessions/{session_id}` takes `DELETE` to delete, `GET` to fetch and `POST` to update. Creating and listing use `POST` and `GET` on `/anthropic/v1/sessions`.

**Session threads** are archived with `POST /anthropic/v1/sessions/{session_id}/threads/{thread_id}/archive`. A `GET` on `/anthropic/v1/sessions/{session_id}/threads` lists them, and appending `/{thread_id}` fetches one.

**Memory stores** mirror sessions. `POST` and `GET` on `/anthropic/v1/memory_stores` create and list them. On `/anthropic/v1/memory_stores/{memory_store_id}`, `DELETE` deletes, `GET` retrieves and `POST` updates, and a `POST` to that path plus `/archive` archives the store.

**Memory versions** are the only object with a redact endpoint, `POST /anthropic/v1/memory_stores/{memory_store_id}/memory_versions/{memory_version_id}/redact`. A `GET` on the same path without `/redact` retrieves the version, and `GET /anthropic/v1/memory_stores/{memory_store_id}/memory_versions` lists versions.